Uploading the full conversation turn after turn is what remains when the Claude Messages API can't keep a message thread (beta `message-threads-2026-08-12`, its short-term server-side store) for that conversation. The system prompt, all earlier messages and the new ones travel together each time. In the Python SDK the call stays on the beta client but passes no `thread` argument and no `betas` argument:

```python
client.beta.messages.create(
    model="claude-opus-5-6",
    max_tokens=16000,
    cache_control={"type": "ephemeral"},
    system=SYSTEM,  # your system prompt
    messages=history + new_messages,  # earlier turns plus this one
)
```

This is the pattern's fallback request.